**Which model runs Claude Security scans? Do we need our own access to it?**

Claude Security scans run on Claude Mythos 5.1 for all Enterprise customers. Anthropic calls Mythos 5.1 its most cyber-capable model. You do not need direct access to the model yourself: Anthropic says that Claude Security gives Enterprise customers "Mythos-quality vulnerability findings" without it. One condition applies. Scans on Claude Mythos 5.1 are offered only through the Claude Security app on Claude.ai, and the separate Claude Security plugin for Claude Code does not provide them.